**Q: I'd rather try my OAuth-protected MCP server from an editor than from the terminal. Is the Inspector the only way to test it?**

No. You can also connect from a Model Context Protocol (MCP) client such as Visual Studio Code:

1. Open the Command Palette and run **MCP: Add Server**.
2. Choose HTTP.
3. Enter the server URL, for example `http://localhost:3000/mcp`.

Use the full URL of your own server, including its path. HTTP is the right choice because MCP's OAuth flow is meant for HTTP-based transports; servers on the stdio transport should retrieve credentials from the environment instead. The MCP Inspector remains the command-line option for running the login flow and calling a tool.